Checking for workarounds is a guardrail for non-promptable Claude offerings, which depend on limits that the product enforces. A workaround is another way to reach Claude that skips the limit, and the check consists of looking for such routes. As an example, a web app may have a limit while the same product's API has none. In that case the offering might still be promptable.